A consultant who shares a terminal during client calls would rather the modernization display stay out of sight until it is asked for. The Code Modernization plugin's live progress pane, an early-access feature for Claude Code, controls this with its `panel` option, set in `/config` or under `pluginConfigs` in settings. The option has three values. `auto`, the default, opens the pane by itself and, while the pane is hidden, draws the show bar, a single row above the prompt with a **show pane** button. `command` opens the pane only when the button or `/modernize-panel` asks for it. `off` neither opens the pane nor draws the bar. For the consultant's calls, `command` keeps the pane available on request.